The field `request_uri_parameter_supported` can mislead a reader of the discovery document for signing in with Claude, a Beta Service. Its value, `false`, reflects one restriction: `auth.claude.com` doesn't fetch an authorization request from a URL hosted by the app. It doesn't disable pushed authorization requests. Those continue to work, and the `request_uri` that one returns is placed in the authorization URL.